**Helm said success, but the old images are still running**

*Question:* This one has me puzzled. I upgraded our self-hosted Claude Managed Agents deployment on Kubernetes, Helm reported that everything went through, and yet the cluster is running the previous release's images. Doesn't success mean the new version is live?

**Answer:** It doesn't when your values files pin images. Look through the server values file (`cma-server-values.yaml`) and each sandbox values file (such as `cma-values.yaml`) that you copied to the new release, and search for these keys:

- `image.tag`
- `image.reference`
- `image.references`

Wherever a copy sets one of them, point it to the images that you built from the new archive. Left unchanged, those values keep the old images running even if Helm reports success.